Corrupted JSON-RPC messages and a broken server are the result when a Go Model Context Protocol (MCP) server that runs over STDIO writes to standard output (stdout). Two everyday Go functions cause exactly that, because stdout is where they send their text: `fmt.Printf()` and `fmt.Println()`. When a STDIO-based Go server misbehaves after a log line was added, check for a call such as `fmt.Println("Processing request")` and remove it. Neither function should ever be used in a STDIO-based server.